The macOS Meeting SDK versioning reference in the partner-built Zoom plugin for Claude sets a priority for upgrade testing. It advises verifying custom UI features first, and it names three of them: annotation, share and immersive. A developer who follows it checks these features before moving on to the remaining tests for an upgraded Zoom macOS Meeting SDK.